**Q: Where do I look up the URLs, how my server proves its identity, and what failures mean when signing users in with Claude?**

Use the Claude Platform reference called "OAuth endpoints and parameters". It documents three things: the endpoints, client authentication (how your registered OAuth app identifies itself), and errors. It applies because signing in with Claude runs on Claude Platform OAuth: every sign-in is an OpenID Connect authorization code flow with Proof Key for Code Exchange (PKCE), with Anthropic as the OpenID provider. The values inside sign-in requests and ID tokens have a separate reference, "Sign-in scopes, tokens, and claims". Signing in with Claude is in beta, so endpoints, parameters, and behavior may change.